Customers of a bicycle rental company keep getting the wrong answer about late returns from its assistant. Jonas, the engineer on duty, is about to add one more line to the agent's main instructions telling it what to say.

Anthropic's single-agent-loop-kit advises a different reflex in Step 5, Upkeep, where it covers shrinking the system prompt: "Delete by default." According to the kit, when behaviour is off, the fix is rarely one more sentence in the system prompt. It is usually a clearer skill or a better tool result. For Jonas, that means looking first at whether the skill that handles returns could be clearer, or whether the tool that it relies on could return a better result. When he does trim the system prompt, his default choice is removal.